Leila manages a sales team and has linked only Slack and Gong. She starts a search for brand materials and is surprised when it halts before searching.

That is the intended behavior of `/brand-voice:discover-brand`, a command in Tribe AI's Brand Voice plugin for Claude Cowork. It treats Notion, Confluence, Google Drive, Box and Microsoft 365 as document platforms, while Slack, Gong, Granola and Figma count as supplementary. With only supplementary platforms connected, the command tells Claude to stop and say:

"You don't have any document storage platforms connected. Brand guidelines and style guides almost always live on Google Drive, SharePoint, Notion, Confluence, or Box. Please connect at least one before running discovery."

Leila needs to connect one document platform and run the command again.